# RBAC Groups in the Claude API: the create operation

An RBAC Group is a named group used for role-based access control (RBAC) in a Claude Enterprise tenant. The Claude API creates one through a single operation, Create RBAC Group, which is called as `POST /v1/organizations/rbac_groups`. The operation belongs to the beta organization part of the Claude API reference, and the object that it returns is accordingly named `BetaRBACGroup`.

Availability is the first thing to establish. The RBAC Groups API as a whole is offered to Claude Enterprise organizations only, and the create operation shares that limit. An organization that is not on Claude Enterprise cannot plan on using it.

The request body is small. It has one parameter, `name`, a string holding the name of the group. The minimum length is 1 character and the maximum is 255, so both an empty string and a 256-character string fall outside the allowed range. A complete body looks like this:

```json
{
  "name": "Engineering"
}
```

Every group made through this operation carries the source type `"direct"`. The caller does not set the value, since `name` is the only body parameter. It appears in the returned object as `"source_type": "direct"`, and it is what an administrator should expect to see on any group that a script or integration created with `POST /v1/organizations/rbac_groups`.